No `login()` call appears when the Zoom plugin's Kotlin sample opens Zoom Contact Center video on Android, although its chat counterpart does log in. After `ZoomCCInterface.getZoomCCVideoService()`, an `init` call whose `ZoomCCItem` has `sdkType = ZoomCCIInterfaceType.VIDEO`, and the video option setters, the code goes straight from the listener to the interface:

```kotlin
service.addListener(object : ZoomCCVideoListener {})
service.fetchUI()
```

The Contact Center skill of the plugin, in the anthropics/knowledge-work-plugins repository, calls this flow the "Video Pattern".